**Catching the thing you broke by accident**

After restructuring an agent, Tomás worries about more than whether each topic still gets handled. As the engineer on the change, he also wants warning if his edit damaged behavior that used to work.

The golden eval in the support-desk example of Anthropic's single-agent-loop-kit splits its tasks along those two concerns. The file `evals/golden.jsonl` holds nineteen end-to-end tasks. Tasks t01 to t12 cover each domain that the support desk handles. The remaining seven, t13 to t19, carry the tag `break-check`, and their job is to notice a change breaking something. The kit scores every change on the same eval before and after, so Tomás can read t01 to t12 for domain coverage and watch the `break-check` tasks for breakage when he compares the two scores.